**Base64 encoding for the Claude API PDF document block**

Base64-encoded bytes are the format that the Claude Cookbook PDF notebook, published August 15, 2023, gives as required for the PDF document block, the Claude API content block that carries a PDF to the model. For that reason the notebook converts its PDF file to base64 before building the request. The encoded string then fills the `data` field of the block's `source`, which is marked `"type": "base64"`:

```python
{"type": "document", "source": {"type": "base64", "media_type": "application/pdf", "data": base64_string}}
```